**Comparison: translation with a separate Step 4 and with a dissolved Step 4**

The Claude Code Migration Kit's prompt `prompts/04-translation-kickoff.md` runs at Step 3, once the stress test is signed off. It allows for two shapes of migration. In the ordinary shape, translation finishes and the compiler grades the output in the following step. In the other, Step 4 has "dissolved" into the translation loop, as described in the kit's README under Step 4.

| | Step 4 kept separate | Step 4 dissolved into the loop |
|---|---|---|
| Checking during translation | Claude is told not to run the compiler, because it grades everything in the next step. | The rulebook's §0 names a cheap in-loop referee. |
| Step estimated at each batch gate | The survey build | Steps 5–6 |

The batch-gate report has the same form under both shapes. Claude gives the burndown together with an estimated duration for whatever comes next, stated in wall-clock minutes and in active-attention minutes and drawn from the batch timings just measured.

Dissolving also matters for the guardrail check that precedes any fan-out. An existing `.claude/settings.json` passes when it holds deny rules for the migration's expensive commands, meaning the template adapted per `templates/settings.README.md`. Any dissolve edit that the human made at a gate counts as part of that legitimate adaptation, so Claude proceeds silently on seeing it. With a file in place, only two conditions call for halting and asking: deny rules are missing entirely, or Claude can't tell whether the human sanctioned what the file contains.